`bearerTokenType` is a string field of Claude Code's `inferenceIdpOidc` setting, the managed key (v2.1.347 or later) for company-account sign-in to an LLM gateway. It chooses which token Claude Code sends to the gateway. With `"id_token"`, the default, the token's audience is the organization's client ID. With `"access_token"`, the audience is the gateway itself, and the `scopes` field becomes required.

```json
{
  "inferenceIdpOidc": {
    "clientId": "YOUR_CLIENT_ID",
    "issuer": "https://login.microsoftonline.com/YOUR_TENANT_ID/v2.0",
    "bearerTokenType": "id_token"
  }
}
```